**Q: I'm new to Anthropic's claude-quickstarts repo on GitHub. What's in the `managed-agents/` folder? Are those snippets or real apps?**

They are real apps. Each project in `managed-agents/` is a complete, runnable application that pairs Claude Managed Agents with a real product surface, such as a browser chat, Slack, Linear or Sentry.

The folder's README describes Claude Managed Agents as agents Anthropic runs for you. It names three parts: server-side sessions, sandboxed tools, and an event stream that your app consumes. So in each quickstart the agent is run by Anthropic, and the project supplies the connection between that agent and the product people actually use.